Three categories describe how a litigation timeline can change between builds: events that are new since the previous build, entries modified because additional sources now support an existing event, and entries that have been removed. Removal is described as rare, and Claude is instructed to record the reason when it happens. This three-part diff is the one used for incremental builds of `chronology.md` by the /chronology skill, which belongs to the litigation-legal plugin in Anthropic's GitHub repository anthropics/claude-for-legal.